Years of shell tinkering left Viktor with a wrapper script that starts Claude Code with a trimmed list of tools. He now wants Claude to do a find, edit, and test sequence in one scripted step, and the session blames `this launch's tool options`.

He wants Code Mode, the experimental feature in which Claude writes JavaScript that makes the tool calls. The tool that runs this code is called `REPL`, and his launch has to allow it. Viktor starts without `--restricted`, adds `REPL` to `--tools`, and removes `REPL` from `--disallowedTools` and from his `deny` rules. Then he starts a new session.

One side effect concerns long builds. If Claude keeps waiting for code instead of running it in the background after he passed tool names to `--tools`, he starts a new session in auto mode, with Code Mode on and without that flag.